Effort settings, which control Claude's token spending, do not carry over reliably from one model version to the next. When adopting Claude Fable 5.2 or Claude Mythos 5.2, run an effort sweep, testing the levels on your own evals, instead of reusing values from Claude Fable 5.1. Claude Opus 5.6 needs a retest too: a given level does not produce the same amount of thinking as on Claude Opus 5.5, and its `medium` default is one level lower than the default on Claude Opus 5 and earlier Opus models.